How long session history is kept, and what compliance coverage applies, are not altered by moving an agent's tools from Anthropic's infrastructure to yours. In Claude Managed Agents, which is in beta, that move is the switch from a cloud environment to a self-hosted sandbox. The switch shifts responsibility for sandbox security to you and leaves retention and compliance coverage as they were.